A researcher starting a literature review faces three jobs: finding relevant papers, deciding which ones deserve reading time, and keeping evidence organized while reading. All three can be handed to Claude acting as a research assistant. With a database such as PubMed connected, a stated research question is enough for Claude to run the search and help rank the results by importance. After that, the researcher uploads papers and works through them one at a time while Claude keeps the findings in order.